**Getting 401 on `/v1/organizations/desktop_config`. Cause?**

The key itself is the problem. On the Admin API endpoint for the Claude Desktop Enterprise Admin Console configuration, `401` means the key you sent in the `x-api-key` header falls into one of four states: unknown, deleted, disabled, or expired. Check which key your script is actually sending. If you need a replacement, the Primary Owner signs in at claude.ai, switches to the Claude Desktop deployment's organization, opens **Organization settings > API**, and clicks **Create key**. Copy the new key immediately, since it can't be viewed again. A missing scope produces a different status, `403`.